While checking on a test run from another device, Amara sees her session halt with a vague notice: `Claude Code stopped because of a problem with your sign-in or organization settings`. It offers two possible areas and does not say which is at fault.

Amara is in a Remote Control session, the Claude Code feature that lets her reach a session from other devices. The detail she needs is in the terminal that runs this command:

```
claude remote-control
```

She returns to that terminal and looks for the words `Session failed:`. The error printed after them identifies the problem. Reading it comes before any repair, since the notice alone cannot tell her whether her sign-in or her organization's settings caused the stop. If a colleague were helping her, that line is the one Amara would copy and send.